The term "voodoo constants" refers to values in an Agent Skill's code and scripts that lack a justification. An Agent Skill is a package of instructions and optional scripts that Claude uses when it becomes relevant to a task. Anthropic's checklist for effective Skills, under its code and scripts heading, sets the acceptable number of such constants at zero: before the Skill is shared, all values should be justified.